**Beginner here. Whose key encrypts our Claude data if we never set one up, and what changes if we supply one later?**

Without a key of your own, Anthropic encrypts your data with an Anthropic-managed key. The alternative is a customer-managed key, also written CMEK: an encryption key that lives in your own key management service and encrypts your data.

If you add one later, build in time. On a workspace that is already serving traffic, a customer-managed key can need as long as a day to take effect, so schedule any verification after that window. Think it through before attaching, too: attaching a key is permanent, and it turns off some features, so check which ones first.